**Why the demo container runs as UID 1000**

UID 1000 in the container of Anthropic's riv2025-long-horizon-coding-agent-demo repository belongs to a non-root user called `agent`, created in the Dockerfile for one specific reason. As the Long-Horizon Coding Agent Demo's onboarding guide states, the Claude Code CLI will not accept `--dangerously-skip-permissions` from root. The `USER agent` line should therefore be left unchanged, since running as a non-root user is the condition for `bypassPermissions`. The repository is archived.